An audit through the Claude Tag API, a beta API available only to Claude Enterprise organizations, reads Slack settings and Bundle attachments but is incomplete by itself. A Claude Tag Bundle is a named set of access, such as connectors and repositories. The audit can miss some attachments, some Bundles, some channels and some Slack Enterprise Grid workspaces. Its results can also differ from what Claude actually does in channels shared across Grid workspaces. Checking claude.ai fills two of these gaps: Bundle attachments to anything other than channels and workspaces, and Grid workspaces that aren't set up.